# Troubleshooting: a RAG search misses an exact incident ID

**Symptom.** A retrieval-augmented generation (RAG) pipeline that relies only on semantic search is asked about a specific identifier, and some of the returned sections don't contain that identifier. Anthropic's Claude with Google Cloud's Vertex AI course shows a concrete case. The query concerns the incident ID "INC-2023-Q4-011", which appears multiple times in the relevant parts of the document. The sections that should come back are Cybersecurity and Software Engineering. Semantic search returns Cybersecurity and Financial Analysis instead.

**Cause.** Semantic search matches on meaning, not on exact text. A section can look similar to the question in meaning while never mentioning the term the user typed, and such a section can take the place of one that does. For this reason semantic search alone doesn't always return the best results, and queries that depend on a precise term are where it can fall short.

**Fix.** Keep semantic search and add lexical search next to it. Lexical search is classic text search that looks for exact terms, and the technique to use for it is BM25 (Best Match 25). Combining the two covers the cases where precise term matching is required, such as looking up an exact ID.

**What to expect afterward.** Run the failing query through BM25. The algorithm recognizes "INC-2023-Q4-011" as a rare and therefore important term. Documents that contain it rank much higher than documents that share only common words with the query, so the sections that actually mention the incident are prioritized over irrelevant ones.